# The `additionalContext` field in Claude Code hooks

Hooks are handlers that Claude Code runs automatically at lifecycle events, and `additionalContext` is the JSON field through which a hook tells Claude something. It belongs inside the `hookSpecificOutput` object, next to the name of the event:

```json
{
  "hookSpecificOutput": {
    "hookEventName": "PostToolUse",
    "additionalContext": "This file is generated. Edit src/schema.ts and run `bun generate` instead."
  }
}
```

Claude Code takes the string, wraps it in a system reminder, and inserts it into the conversation at the spot where the hook fired. The interface doesn't show it as a chat message, yet Claude reads it when the next model request goes out.

The event determines the position of the reminder:

| Event | Position |
| :- | :- |
| `SessionStart`, `SubagentStart` | Start of the conversation, ahead of the first prompt |
| `UserPromptSubmit`, `UserPromptExpansion` | Alongside the submitted prompt |
| `PreToolUse`, `PostToolUse`, `PostToolUseFailure`, `PostToolBatch` | Next to the tool result |
| `Stop`, `SubagentStop` | End of the turn, as non-error feedback, and the conversation continues so that Claude can act on it |
| `PostModelSwitch` | With the next request after the switch |

Multiple hooks can contribute to one event. Claude gets every `additionalContext` value they return, and the 10,000-character cap is measured on each string separately. A string that contains an opening or closing system reminder tag reaches Claude with that tag escaped, so `<system-reminder>` becomes `&lt;system-reminder>`.